**`ConversationId` and the derived client (Anthropic C# SDK tracing)**

`ConversationId` is a member of the `OpenTelemetryRequest` option in the Anthropic C# SDK, and it sets the conversation ID used in OpenTelemetry tracing for the calls of one conversation. It is applied with `WithOptions`, which returns a derived client. Calls belonging to that conversation are then made on the derived client, named `conversation` here.

```csharp
var conversation = client.WithOptions(options => options with
{
    OpenTelemetryRequest = new() { ConversationId = "conv_42" },
});
var message = await conversation.Messages.Create(parameters);
```